# Code review: the webhook sender in an MCP Events server

The change under review implements webhook delivery for the MCP Events extension (SEP-3415, created 2026-10-05, Final), in which a client supplies a callback URL through `events/subscribe` and the server POSTs signed events to it. The logic, in pseudocode:

```text
on subscribe:
    ip = resolve(hostname of callback URL)
    reject if ip is in 10.0.0.0/8 or 192.168.0.0/16

on each event:
    POST to callback URL by hostname, following redirects
```

**Comment 1: the blocklist is too short.** Validating callback URLs is a MUST, as the defense against server-side request forgery (SSRF). The server SHOULD refuse any URL whose resolved IP is not globally routable according to the IANA IPv4 and IPv6 Special-Purpose Address Registries, unless it has been explicitly configured to permit such addresses. Missing examples include `127.0.0.0/8`, `172.16.0.0/12`, `169.254.0.0/16`, `::1`, `fc00::/7` and `fe80::/10`. These ranges are illustrations, and the registries define the rule. An allowlist of permitted URL patterns MAY be added on top.

**Comment 2: the check runs only once.** With DNS rebinding, an attacker's hostname resolves to a public IP during subscribe and to a private IP when an event goes out. Validation MUST therefore also run at delivery time. Resolve the name, test the IP against the blocklist, then open the connection to that exact IP, putting the original hostname in the `Host` header and in TLS SNI. The address then cannot change between check and connection.

**Comment 3: redirects are followed.** Delivery requests MUST NOT follow HTTP redirects. A public endpoint could answer with a redirect to an internal address and get around the blocklist.

Revised delivery step:

```text
on each event:
    ip = resolve(hostname of callback URL)
    reject if ip is not globally routable
    connect to ip, Host and SNI = hostname, no redirects
```